**Before I pass this to whoever reads our contracts: which agreement does EFS fall under, and is it generally available?**

Enterprise Frontier Safeguards (EFS), Anthropic's Zero Data Retention offering for eligible organizations that use Claude's most capable models, is in beta. It is available under your organization's agreement with Anthropic. Examples of the terms involved are the Internal use only terms, the Commercial Terms of Service (https://www.anthropic.com/legal/commercial-terms), and the Service Specific Terms (https://www.anthropic.com/legal/service-specific-terms). One agreement that does not apply is a Business Associate Agreement (BAA): EFS is not covered under it and is not a HIPAA-eligible service, so protected health information must stay out of any workspace that uses EFS.